The Claude API's `400` error body for an invalid beta name in the `anthropic-beta` header has three top-level fields: `type`, set to `"error"`, an `error` object, and `request_id`. Inside `error` are a second `type`, set to `invalid_request_error`, and a `message`.

```json
{
  "type": "error",
  "error": {
    "type": "invalid_request_error",
    "message": "Unexpected value(s) `invalid-beta-name` for the `anthropic-beta` header. Please consult our documentation at platform.claude.com/docs or try again without the header."
  },
  "request_id": "req_011CcnGfC9fELffo2EALu4Wd"
}
```